**Worked example: a dark mode plan as a Pydantic object**

A Python developer wants an agent from the Claude Agent SDK to plan dark mode support for a React app, and wants the plan back as an object rather than prose. The SDK's structured outputs feature returns JSON validated against a schema. Pydantic, a Python library, spares the developer from writing that JSON Schema by hand: it generates the schema from classes and later turns the response into a fully typed object with autocomplete and type checking.

Two `BaseModel` classes describe the plan. They nest, since `FeaturePlan` holds `steps: list[Step]`. Calling `FeaturePlan.model_json_schema()` yields the schema, which goes into the `output_format` argument of `ClaudeAgentOptions`, and that object becomes the `options` argument of `query()`.

```python
import asyncio
from pydantic import BaseModel
from claude_agent_sdk import query, ClaudeAgentOptions, ResultMessage


class Step(BaseModel):
    step_number: int
    description: str


class FeaturePlan(BaseModel):
    feature_name: str
    steps: list[Step]


async def main():
    try:
        async for message in query(
            prompt="Plan how to add dark mode support to a React app.",
            options=ClaudeAgentOptions(
                output_format={
                    "type": "json_schema",
                    "schema": FeaturePlan.model_json_schema(),
                }
            ),
        ):
            if (
                isinstance(message, ResultMessage)
                and not message.is_error
                and message.structured_output
            ):
                plan = FeaturePlan.model_validate(message.structured_output)
                for step in plan.steps:
                    print(f"{step.step_number}. {step.description}")
    except Exception as error:
        print(f"Session ended with an error: {error}")


asyncio.run(main())
```

Three checks guard the parse: the message must be a `ResultMessage`, its `is_error` must be false, and `structured_output` must be present. Once they pass, `model_validate` produces the typed `plan`.

The `try`/`except` block covers the failure path. When the run yields an error result, for instance `error_max_structured_output_retries`, a single-shot `query()` in Python raises an exception afterward.